**How do I see every credential stored in one of my vaults through the Claude API?**

Send a `GET` request to `/v1/vaults/{vault_id}/credentials`. This is the List Credentials endpoint, which is in beta. It works on one vault at a time: the `vault_id` path parameter, a string, identifies the vault whose credentials you want listed. With a vault ID such as `vlt_011CZkZDLs7fYzm1hXNPeRjv`, the path becomes:

```
GET /v1/vaults/vlt_011CZkZDLs7fYzm1hXNPeRjv/credentials
```

The vault goes in the URL path, and the query string is used for the optional `include_archived`, `limit` and `page` parameters. The documented example requests send the beta header `anthropic-beta: managed-agents-2026-04-01` along with `anthropic-version: 2026-10-21`.